A veterinary clinic chain wants short slide decks on pet dental care for its waiting-room screens. Its Go developer has drafted a Messages API request that names Anthropic's slide-building add-on but leaves `Tools` empty, on the assumption that the add-on is self-contained.

That add-on is an Agent Skill, loaded through the request's `Container` field. Agent Skills need a code execution tool declared in the same request, so the draft is missing half of what it needs. With the Anthropic Go SDK, the skills list and the tool travel together in `anthropic.MessageNewParams`:

```go
skills := []anthropic.SkillParams{
    {Type: anthropic.SkillParamsTypeAnthropic, SkillID: "pptx", Version: anthropic.String("latest")},
}

// fields of anthropic.MessageNewParams
Container: anthropic.MessageCreateParamsContainerUnion{
    OfContainers: &anthropic.ContainerParams{Skills: skills},
},
Tools: []anthropic.ToolUnionParam{
    {OfCodeExecutionTool20260521: &anthropic.CodeExecutionTool20260521Param{}},
},
```

The empty `{}` is enough for the tool struct, since the zero values of its `Name` and `Type` marshal correctly. Both fields are non-beta and go through `client.Messages.New`.